A user who wants to know the credit cost of an app audit ahead of time gets it stated before the first paid call. The audit itself is read-only, covers one app, scores eight checks for each market, and returns at most three priorities with dates. In the AppFollow AI Toolkit plugin for Claude, this ASO (app store optimization) audit is started with the `/aso-audit` command.